Context written for an AI coding tool grows at its own pace and applies across every branch and time point of a project, and Brendan MacLean found that holding it inside Skyline's code repository was becoming limiting. A shared repository remains a valid option, according to Anthropic's account of his work with Claude Code, provided the context is versioned, maintained and available when needed. For Skyline, the MacCoss Lab's protein analysis software, he chose a dedicated repository named `pwiz-ai`.